**Second deploys, budgets and other waiting calls**

An agent that deploys two branches in one turn falls outside what the background-deploy example was written for. So does a session that carries a budget, or one where a different tool call needs a response from your client. The example's event loop starts work only for `agent.custom_tool_use` events named `deploy`, and it expects a single such call. One `deploy` call, no budget and no other call waiting on you are the three assumptions of the Python async tools tutorial program for Claude Managed Agents (beta).